**Troubleshooting: desktop extensions in Claude Desktop**

Desktop extensions are .mcpb packages that install local Model Context Protocol (MCP) servers in Claude Desktop. Match the symptom to its checks.

*The extension won't install.* Make sure Claude Desktop is on its latest version. Download the extension file again, since the first copy may be corrupted. Confirm that the disk has enough free space.

*It shows as installed, but its tools are missing.* Restart Claude Desktop, which refreshes the extension registry. Next, click the extension under Settings > Extensions and look for required fields left empty and for mistyped API keys or credentials. If the configuration includes file paths, each must point to a directory that exists and that you can access.

*A permission or security error appears.* On macOS, security warnings call for a look at System Preferences > Security & Privacy. On Windows and Linux, confirm that Claude Desktop is permitted to access the directories it needs. In an enterprise environment, verify that your organization's policies have desktop extensions enabled.

*You can't tell whether the server is connected.* Click the "+" button at the bottom of the chat box and choose "Connectors", which lists connected MCP servers with their tools. Developer settings, found under Desktop app, offer a second view with connection status and MCP server logs.

*You are the developer and need more detail.* Enable debug logging in Claude Desktop settings and check the extension logs in the Extensions settings panel.